**Troubleshooting the Anthropic Rust SDK: build and request problems**

These entries cover the Anthropic Rust SDK, which is in beta.

**The project does not build on a new machine.** Check the toolchain and the dependencies. The minimum supported version is Rust 1.94.1. The project needs the SDK, added with `cargo add anthropic`, and the Tokio runtime, added with `cargo add tokio --features macros,rt-multi-thread`.

**The compiler rejects a `MessageCreateParams::builder()` chain.** Look for a missing required parameter. The builder has a method for every parameter, and leaving a required one out is a compile error by design. This chain is complete:

```rust
let params = MessageCreateParams::builder()
    .model(Model::ClaudeOpus5_6)
    .max_tokens(1024)
    .messages([MessageParam::user("Hello, Claude")])
    .build();
```

**A message that mixes images and text does not compile.** Inspect the array given to `MessageParam::user`. Image and document blocks each need `.into()`, and the text goes in as `ContentBlockParam::text`:

```rust
let question = MessageParam::user([
    ImageBlockParam::from_url("https://example.com/photo.jpg").into(),
    DocumentBlockParam::from_file_id("file_abc123").into(),
    ContentBlockParam::text("How do these compare?"),
]);
```

**The setup uses an organization-scoped key, and no workspace has been named.** A personal or service account API key that is scoped to the organization must be accompanied by the workspace ID. Send it in the `anthropic-workspace-id` request header.

**A follow-up question arrives without the earlier turns.** The parameters carry the conversation. Send them as `create(&params)`, then chain `.add_message(reply)` and `.add_message(MessageParam::user("Tell me more."))` onto `params` before the next `create(&params)` call.